# How to remove Claude Desktop's SSH programs from a Linux or macOS remote machine

In an SSH session, Claude Desktop runs Claude Code on a remote machine. It installs Claude Code and a helper program, which runs as the `server` process, in `~/.claude/remote/` for the user it logs in as. These steps remove both programs for one user on Linux or macOS.

1. **Quit Desktop on every computer the user connects from.** Desktop can reconnect on its own, and its next connection reinstalls both programs.

2. **List the processes.** Log in to the remote machine as that user and run:

   ```bash
   pgrep -fl "$HOME/.claude/remote/"
   ```

   On macOS, a Claude Code process shows a path under `ccd-cli/`. On Linux, it shows a version such as `2.1.321-3fb3e65`.

3. **Stop Claude Code before the helper.** Pass the PID of each Claude Code process to `kill`, then repeat the `pgrep` command until no Claude Code process appears. Ending a `server` process first can leave running a command that Claude Code had started.

4. **Stop the helper.** Run `kill` with the PID of each `server` process.

5. **Find background programs.** Programs that Claude Code left running in the background are missing from the `pgrep` output. List the user's processes and end the ones you recognize as started by Claude Code:

   ```bash
   ps -u "$(id -un)" -f
   ```

6. **Delete `~/.claude/remote/`.** This removes the installed files. Claude Code's own data in `~/.claude/`, such as session transcripts, stays unless you remove it in a separate step.